**`--input-format stream-json`** sessions in Claude Code got improved startup in version 2.1.274. The first turn no longer waits up to 2 seconds for MCP (Model Context Protocol) servers that are still connecting, when those servers' tools are ones that tool search defers. The deferred tools arrive on a later turn.

```bash
claude --input-format stream-json
```